**When a response stream goes quiet for a while, does the Claude apps gateway send anything to keep the connection alive? Ours is on an older build.**

It depends on the upstream, meaning the model provider behind the gateway, and on the gateway version. For every upstream except `provider: anthropic`, the gateway writes a server-sent events (SSE) `ping` once the stream has been silent for about 15 seconds. For `provider: anthropic`, it passes along the pings that the Anthropic API generates itself.

Check your version number. A gateway older than v2.1.229 sends nothing during quiet stretches on the non-`anthropic` upstreams. You have two fixes: update the gateway, or raise the idle timeout on the load balancer in front of it.